**The feature-dev workflow handed me several architecture designs and I can't decide between them. How should I choose?**

This happens in Phase 4 of the `/feature-dev` workflow, the architecture step where the `code-architect` agent is triggered. The README of the Feature Development Plugin (feature-dev), from Anthropic's `claude-plugins-official` repository, addresses it under the troubleshooting heading "Architecture options overwhelming".

Its first piece of advice is to trust the recommendation, because that recommendation is based on analysis of your codebase. Should you remain unsure, ask for more explanation. When still in doubt, the README says to pick the pragmatic option. The choice carries forward, since Phase 5 implements the feature using the architecture designed in Phase 4.